A help-desk technician at a logistics firm gets a ticket from a dispatcher who says he ended one of his Claude sessions on a borrowed laptop and wants to know whether it worked. The technician has only his word to go on.

The Compliance API activity feed can show it. `GET /v1/compliance/activities` lists activities for the caller's tenant, meaning the parent organization, or the organization itself when it has no parent. A user revoking a specific session appears as type `session_revoked` (the `SessionRevoked` object):

```
GET /v1/compliance/activities?activity_types[]=session_revoked
```

The record carries only the common fields: `type`, `actor`, `id`, `created_at`, `organization_id` and `organization_uuid`. No type-specific field names the revoked session, so she looks at `actor` and `created_at`. A page can hold fewer than `limit` activities while `has_more` is `true`, so she keeps paging until `has_more` is `false`.